Homework Helper is a ClassDojo tool for parents, described by the company's Head of Product, Tom Pryor, in Anthropic's case study on ClassDojo's use of Claude. In his words, "Homework Helper breaks concepts down in a way that empowers parents to support learning without doing the work for their child."